During an on-call shift, Ben needs a quick look at his organization's federated access rules for Claude. He has a terminal and no wish to write a program, so he wants a single command to paste.

A curl call to the Claude API's List Federation Rules endpoint does the job:

```bash
curl https://api.anthropic.com/v1/organizations/federation_rules \
    -H 'anthropic-version: 2026-10-21' \
    -H "Authorization: Bearer $ANTHROPIC_API_KEY"
```

The variable name can mislead. Although it reads `ANTHROPIC_API_KEY`, the bearer credential for this endpoint must be an OAuth access token with the `org:admin` scope, because Admin API keys are not accepted. Such a token comes from `ant auth login --scope org:admin` or from a workload identity federation rule. With no query parameters, Ben gets up to 20 rules on the first page, with archived rules excluded.